**Q: Got `storage_bucket_unreadable` trying to pull a flagged message. Is that an outage on Anthropic's end?**

That code points at your own bucket. The Safety Cases API returns a 400 with `error.details.error_code` set to `storage_bucket_unreadable` when your bucket refused a message read, which is a request to read a flagged message. Resolve the bucket problem, then try the read again.

You may also meet a related code, `customer_storage_refusal_unattributed`. It means the refusal came from either your bucket or your customer-managed key, and Anthropic can't determine which one. In that case, examine the bucket and the key.

With either code, contact your Anthropic account team if the 400 continues after you've fixed the cause and retried.